**Cowork and Claude Code sessions in the Compliance API**

Cowork and Claude Code were the two products for which the Compliance API session endpoints left beta on August 26, 2026. These endpoints are used to retrieve session transcripts. The change in status was specific to those two kinds of session: transcripts of Claude Science and Claude for Microsoft 365 sessions, added to the local session endpoints on the same date, were in beta.